**Q: What options make the Zoom Video SDK capture my camera in HD when video starts?**

Pass HD options to `stream.startVideo`. The HD Video Resolution guide in the partner-built Zoom plugin (Anthropic's knowledge-work-plugins repository) uses this call for the web Video SDK:

```javascript
// Start video with HD enabled
await stream.startVideo({
  hd: true,           // Enable 720p
  fullHd: true,       // Enable 1080p (if supported)
  captureWidth: 1280,
  captureHeight: 720
});
```

Setting `hd: true` enables 720p. The separate `fullHd: true` flag enables 1080p, on the condition that 1080p is supported. In this example, `captureWidth` and `captureHeight` are set to 1280 and 720. The same guide notes that sending 720p video also requires SharedArrayBuffer, without which the maximum sending resolution is 360p.